**Routines in Claude Tag**

Routines are scheduled jobs that Claude runs in a Slack channel. A routine is created in plain language by naming the schedule and what the post should contain:

```text
@Claude every Friday at 3pm, post a summary of this week's requests: how many, top themes, and anything still unrouted.
```

With both specified, Claude posts the same shape every week, so one week can be compared with the last. Asking for anything still unrouted adds a sweep for dropped requests to the recap.